**Choosing which address to bill Claude purchases to**

A company with several offices may wonder which location belongs on its Claude account. The answer is the primary place of business where the product is received, and that location is what the billing address should show. Since taxes on Claude purchases are calculated from the billing address, the customer should make sure it points to that primary business location.